Migrating from Claude Haiku 4.5 to Claude Haiku 5.5 changes three limits at once. The context window grows from 200K to 1M tokens. Max output, the limit on the synchronous Messages API, doubles from 64K to 128K tokens. The reliable knowledge cutoff, meaning the date through which a model's knowledge is most extensive and reliable, shifts from Feb 2025 to Jun 2026. Claude Haiku 4.5 is the legacy model in this pair, and Claude Haiku 5.5 is the current one.